`shares.list`, reached through `client.organization.plugins` in the Python SDK, takes the ID of a member-owned plugin and returns that plugin's shares from the Claude Enterprise Plugins API. A plain `for` loop over the result requests further pages when they are needed. The key must have the `read:plugins` scope, and an organization-owned plugin's ID returns `404`.

```python
client = anthropic.Anthropic()

shares = client.organization.plugins.shares.list("plugin_01Mr2wP7sU3aJ8vX5cY6nS9t")

for share in shares:
    print(f"plugin_id: {share.plugin_id}")
```